Worried that a prior-authorization assistant might file a request under the wrong member, a developer pins the member ID inside the tool's JSON schema on every Claude API call:

```json
{"member_id": {"type": "string", "const": "MBR-448210"}}
```

The tool uses `strict: true`, and the organization has HIPAA readiness, the Claude API arrangement for protected health information (PHI). The pinned ID breaks its handling rules. For strict tools and structured outputs, the schema is compiled into a grammar and cached apart from message content, without the same PHI protections.

Patient-specific information should appear only in message content, where HIPAA safeguards protect it. The developer should state the member ID in the prompt and leave the schema free of patient details:

```json
{"member_id": {"type": "string"}}
```

The application's own code can compare the returned ID with the expected one before filing.